**Choosing DNS or HTTP authentication for your own domain**

DNS or HTTP authentication is worth considering in the MCP Registry (in preview) when a remote Model Context Protocol server's URL is on a domain the publisher controls. These methods let the server name reflect that domain, as `com.example/weather` reflects `example.com`. Users can then see that the server name and the remote URL belong to the same publisher, although the Registry itself does not verify the URL.